A button that ends up beneath Claude's mobile navigation bar is one the user can't tap. To avoid this in an MCP App, the interactive parts need to sit clear of both the navigation bar and the chat input while honoring the content margins of the chat screen. The region that meets those conditions is called the safe area, and users have no way to interact with elements placed beyond it.